**`strict: true` on Java tool runner tools**

`strict: true` is the setting that puts a tool under strict tool use, and the Claude Java SDK applies it to every tool defined as a `BetaRunnableTool`. That type belongs to the tool runner, a beta SDK helper that executes tools and handles the request/response cycle. The input class supplied by the developer is also what the SDK uses to generate the JSON schema and the input parsing. Nothing in the definition below mentions strictness, yet the tool carries the flag:

```java
BetaRunnableTool getWeather = BetaRunnableTool.of(
    GetWeather.class,
    input -> BetaToolResultBlockParam.Content.ofString("20°C, Sunny"));
```